An IT coordinator at a public library is asked by the outreach team to approve a Claude plugin for drafting Mastodon posts. Her first question is whether anyone has confirmed who the developer is.

The marketplace page for Mastodon Posts Skills - Automations.app answers this in its developer tier field, which reads Verified. In the Claude marketplace, "Verified plugins come from developers whose identity Anthropic has verified." The page names the maker as Automations.app, so the tier tells her that Anthropic has verified that developer's identity. The statement is about who the developer is, and she records it that way in her approval notes. A "Learn more" link sits beside the tier explanation on the listing if she wants further detail on what the label means.